To point a refused prompt from a Claude Message Batch at `claude-opus-4-8` while keeping its identifier unchanged, build a new batch request around the old ID. With the Anthropic Python SDK, `entry` is a result whose stop reason was `refusal`, `prompts` maps IDs to the saved prompt text, and `retries` is a list that collects the new requests:

```python
retries.append(
    {
        "custom_id": entry.custom_id,
        "params": {
            "model": "claude-opus-4-8",
            "max_tokens": 1024,
            "messages": [{"role": "user", "content": prompts[entry.custom_id]}],
        },
    }
)
```

The identifier carries over in `custom_id`, while the model, token limit and messages go inside `params`.